**Null `speed` on a fallback entry: Python, TypeScript, Ruby and PHP SDKs**

A fallback entry names the model that takes over a refused Claude API request. Its `speed` field can be sent as `null`, and each SDK writes that in its own way.

Python:
```python
{"model": model, "speed": None}
```
TypeScript:
```typescript
{ model, speed: null }
```
Ruby:
```ruby
{model: model, speed: nil}
```
PHP:
```php
BetaFallbackParam::with(model: $model)->withSpeed(null)
```

In server-side fallback, this null means standard speed with the `server-side-fallback-2026-07-01` beta and counts as not set with `server-side-fallback-2026-06-01`.